A usage dashboard for a podcast research tool logs tokens per Claude API call. Calls that condense a conversation show up as zero, and the developer suspects a logging bug.

The logger is probably reading the wrong fields. On-demand compaction is the beta feature (header `compact-2026-09-04`) that returns a summary in place of a reply. An example compaction response from `claude-opus-5-6` reports its usage like this:

```json
"usage": {
  "input_tokens": 0,
  "output_tokens": 0,
  "iterations": [{ "type": "compaction", "input_tokens": 144, "output_tokens": 276 }]
}
```

Both top-level counts are 0 here. The tokens spent on summarizing appear under `usage.iterations`, in an entry whose `type` is `"compaction"` and which has its own `input_tokens` and `output_tokens`. In this example they are 144 and 276. The dashboard should read that entry to record the summarization.